**New to this. What do I actually have to set up so a proxy can decrypt and modify the HTTPS requests my Claude Code agent makes?**

What you need is a TLS-terminating proxy, one that decrypts traffic, inspects or changes it, and re-encrypts it before forwarding. For Claude Code or an Agent SDK agent, setup has three parts:

1. Run the proxy outside the agent's container.
2. Install the proxy's CA certificate in the agent's trust store, so the agent accepts the certificates the proxy presents.
3. Set `HTTP_PROXY` and `HTTPS_PROXY` so traffic flows through the proxy:

```bash
export HTTP_PROXY="http://localhost:8080"
export HTTPS_PROXY="http://localhost:8080"
```

Be aware that some programs ignore these variables and connect directly, so the third step does not catch every tool by itself.